No email goes out without explicit confirmation on each send: that is what Anthropic's product guide says Claude Cowork holds to when working in a user's inbox. The statement accompanies an example in which a chief of staff returns from a long weekend to 120 unread emails. The prompt has threads sorted under four labels, "needs a response today," "can wait a week," "FYI only" and "escalate to [exec]," and asks for replies to be drafted, not sent. Claude Cowork delivers a triage summary along with a file of draft replies for review.